InHeat Control is a plugin listed on the Claude marketplace at claude.com. With it, a user can ask Claude about the buildings, apartments and controllers that the user manages in InHeat Admin. The listing attaches two conditions: the plugin is read-only, and it is meant for InHeat customers in the European Union. It is installed through the "Add to Claude" link on its marketplace page.